Signing Claude out of Google and taking the Google Drive connector off your Claude account are separate actions. For the sign-out, open the connector's page from your connectors list and choose **Disconnect**, which is either on the page itself or in the three-dot menu; connecting Google Drive again signs you back in. For dropping the connector from the account, open that three-dot menu and choose **Remove**.